**Open redirection in MCP authorization**

Open redirection is an attack in which someone crafts malicious redirect URIs to direct users to phishing sites. The Model Context Protocol (MCP) authorization specification, version 2026-07-28, places a MUST on each party to prevent it. MCP clients MUST have their redirect URIs registered with the authorization server. Authorization servers MUST validate exact redirect URIs against the pre-registered values, so a URI that differs from what was registered fails the check.